**The `-` argument of `claude mcp add-json`**

Passing `-` in place of the JSON argument makes `claude mcp add-json` take a Model Context Protocol (MCP) server configuration from a pipe. This form requires Claude Code v2.1.327 or later, and you must run the command outside a Claude Code session. The piped JSON still has to conform to the MCP server configuration schema.

```bash
cat server.json | claude mcp add-json <name> -
```